Facing an empty search box, a clinic student knows her issue is a tenant's broken heater but not how to phrase a query that returns useful cases.

The `research-start` skill, part of the legal-clinic plugin in Anthropic's anthropics/claude-for-legal repository, has Claude suggest search terms for Westlaw or whatever tool the clinic uses. For a habitability question, its example query for Westlaw is:

```
"warranty of habitability" /s heat! & [State]
```

Its example for CourtListener is:

```
implied warranty of habitability AND (heat OR heater) AND [State]
```

She fills in her state where `[State]` appears and runs the searches herself. The skill describes these as starting queries and tells the student to refine them based on what comes back, so her first set of results should shape the next search.